A beekeeping cooperative keeps hive inspection records behind a small MCP server, and its one developer wants Claude to read them without opening a public port. She has created an MCP tunnel on Claude Platform (research preview, access by request) and generated certificates. What she lacks is the file telling the proxy, the tunnel container that terminates inner TLS, how to run.

That file is `config/mcp-proxy.yaml`. The quickstart writes it on macOS or Linux like this:

```bash
cat > config/mcp-proxy.yaml <<EOF
listen_addr: ":8080"
tunnel_domain: ${TUNNEL_DOMAIN}
tls:
  cert_file: /data/tls.crt
  key_file: /data/tls.key
routes:
  echo: http://hello-mcp:9000
EOF
```

Four top-level keys appear. `listen_addr` puts the proxy on port 8080. `tunnel_domain` holds the Domain value copied from the tunnel's Connection section in the Claude Console. The `tls` block names the server certificate and its private key. `routes` is the map from subdomains to MCP servers.